**Q: My Claude Managed Agents agent runs a command-line tool that reads its API token from an environment variable. What's the proper way to supply that secret?**

Store it in a vault as an environment variable credential. Claude Managed Agents vaults have supported this credential type since June 9, 2026. It securely injects secrets into the agent's sandbox, and it's designed for CLIs, SDKs and other services that authenticate through environment variables, which matches your tool.

These credentials also gained an `injection_location` setting on June 30, 2026. It controls whether the credential's value is substituted, at egress, into the agent's outbound request headers, the request body, or both.